An enterprise architect reviewing the Claude for Office add-in asks a forward-looking question: the rules she writes today point at documents, but if other kinds of targets arrive later, will her team have to learn a new setting?

They won't. In an `access_policies` statement, built with the claude-for-msft-365-install plugin, the `resource` is what adds granularity, and its `type` field is the extension point. Today the resource is a document, either `open_file` (the document open in Office) or `uploaded_file` (a file attached to the conversation). It is identified by its Microsoft Purview sensitivity label or, for the open document only, by its file path. Further resource types plug into the same shape without a new config key. A resource looks like this:

```json
"resource": {
  "type": "open_file",
  "identifiers": [{ "type": "mip_label_guid", "equals": "<guid>" }],
  "description": "Highly Confidential"
}
```